**Q: I've only run the Managed Agents `ant` worker on Linux. What gotchas should I expect moving it to macOS?**

For a self-hosted sandbox in Claude Managed Agents (beta), expect four differences. First, the macOS root volume is read-only, so `mkdir` can't create `/workspace`. Use your home directory:

```bash
mkdir -p ~/workspace
ant beta:worker poll --workdir ~/workspace
```

Second, if the agent uses skills, add that directory's full path to its system prompt. Running `echo ~/workspace` prints the path. Third, the worker's bash tool runs the system Bash 3.2 at `/bin/bash`, and installing a newer Bash with Homebrew doesn't change that. Fourth, memory stores work only after you prepare the macOS host for them.